**Worked Example: Planning a Lesson with Claude and Oak National Academy**

Suppose a teacher has connected the Oak National Academy connector to Claude and is planning a lesson on a topic that pupils met in an earlier Key Stage, one of the phases of England's national curriculum.

She starts by asking what pupils should already know and where they tend to go wrong. Oak content available through the connector includes prior knowledge requirements and common misconceptions, along with keywords, high-quality explanations, quiz questions and cross-phase topics. The connector's keyword and graph tools carry matching names: `get-prior-knowledge-graph`, `get-misconception-graph`, `get-keywords` and `get-keyword-graph`.

Her question about earlier learning suits the way the library is organised. According to Oak's listing in the Claude marketplace, its lessons and resources cover every national curriculum subject across Key Stages 1 to 4, are planned for progression across those phases, and include cross-curricular links between subjects.

Next she asks about an existing Oak lesson on the topic. The connector has four lesson tools: `get-lessons-summary`, `get-lessons-transcript`, `get-lessons-quiz` and `get-lessons-assets`. The listing says subject experts make and quality-assure all of Oak's resources ("Made by teachers, for teachers"), so that Claude has a solid curriculum base to work from instead of generating material from scratch.

Finally she reviews the draft plan. Oak does not endorse Claude's outputs, which are AI-generated. The listing treats the teacher as the expert who knows her pupils best, and asks her to check carefully that what she creates is right for those pupils and her context.